**Q: Where's the audit trail when Claude reviews pull requests?**

The pull request itself is the audit record. Claude's review follows the policy in `REVIEW.md`, a file the tech lead writes at the repo root, and that policy is applied to all PRs. Four kinds of activity are logged in the PR history: the findings from the review, the fixes, the ratings given to findings, and the approvals. For example, when someone tags `@claude` on a review comment through the claude-code-action and Claude pushes a fix, the PR thread records both the request and the change. For the approvals to come from humans, branch protection must require review from code owners who are people.